`--safe-mode` is a Claude Code flag, added in version 2.1.169, that starts the tool with all customizations disabled for troubleshooting. The customizations it switches off are CLAUDE.md, plugins, skills, hooks and MCP servers. It is passed when launching Claude Code:

```bash
claude --safe-mode
```

The same release also added `CLAUDE_CODE_SAFE_MODE` as a companion way to get this behavior.